Choosing which bucket to connect affects what a company later receives from Enterprise Frontier Safeguards (EFS) on Claude Platform. Without a suitable one, any request that includes a user profile ID produces no Safety Case for the company. A suitable bucket is one that can accept Safety Cases along with readable copies of the prompts and responses, and those copies are called Transcripts.